**Reading the top row: what each early result means in a Claude staircase walk**

A staircase walk searches a grid of Claude model tiers (rows) and effort levels (columns) for the cheapest cell that clears a quality floor registered in advance. It opens on the highest cost-plausible new-generation tier at low effort. From that top-left corner every result has one meaning, whereas a fail at the bottom left would leave two uphill moves, both needing a probe.

**The first probe passes.** The cell becomes the incumbent, the cheapest known pass. The rest of its row is dropped and the walk moves down a tier, entering only cells projected to cost less than the incumbent.

**The first probe fails.** Lower tiers at low effort are presumed to fail too, so a whole column is pruned and the walk moves right. The probe itself had a bounded budget, being the top tier's cheapest cell. This is why admitting a doubtful tier to the grid is an inexpensive mistake.

**Fails continue along the row.** No incumbent exists before the first pass, so no cost ceiling limits these rightward steps. They are cost-unbounded by construction, which is the price of using the top row as a regime test.

**The low cell fails and the row's passes are priced near the tier above the grid.** Probe that extension tier's low cell before stopping. Nothing else in the walk can catch a tier that was wrongly excluded, since that error is otherwise silent.

**The entire top row fails.** The eval sits at or above the models' capability frontier. An upgrade is then a quality matter and offers no cost story, so end the search for savings and report that finding.